When you want Claude to hand a piece of a task to a specialist that came with a plugin, work in Cowork or Claude Code. An ordinary chat conversation won't load that specialist; only one using the unified Claude experience, where chat and Cowork are combined, is exempt from that limit. The plugin component that supplies these specialists is called an agent.